To use `"fallbacks": "default"` on the Claude API, or to have an entry's `output_config` merged with the request's one field at a time, send the `server-side-fallback-2026-07-01` beta. Lists work with it as well. A list-only beta also exists, in which an entry's `output_config` overwrites the entire object, `null` is treated as not set, and `"default"` or an unsupported effort, task budget or `thinking` gets a 400 error. You fix unsupported settings by giving the entry the complete field. That beta is `server-side-fallback-2026-06-01`. Any third `server-side-fallback` beta makes `fallbacks` fail with a 400.